"It sounds sensible, so why did it fail?" A product manager at a logistics firm is reviewing automated grades for an internal assistant and disputes several low marks.

The July 2024 Claude Cookbook guide "Retrieval augmented generation" shows the rule at work. In its end-to-end evaluation, a judge model compares each generated answer with a reference answer, and it marks the answer incorrect when a critical element of the reference is missing, however reasonable the rest is. In the recorded run, Claude 3.5 Sonnet failed an answer about chain of thought prompting that covered latency but omitted the other of two key factors, whether the task needs in-depth thinking. It failed another that discussed cost and speed generally without naming 95th percentile response time and average cost per classification. The manager should read each verdict's `<explanation>` to find the omitted element.